**One flag for shortened strings and explanatory notes**

Suppose an exporter wants to find blocks in a Claude Enterprise local session transcript that are cut short or merely explanatory. A tool string trimmed at a character boundary by a byte cap ends with a note like `…[truncated; pass tool_result_max_bytes=-1 for the server max]`. Text that hit the roughly 1 MiB ceiling for `text` blocks stays capped whatever parameters are sent. Bracketed notes such as `[system prompt content not shown]` open endpoint-generated marker messages, and client-asserted messages open with similar notes. The Compliance API marks each of these blocks `"truncated": true`.